**`thinking_modified`: error, diff line and remedy**

`thinking_modified` is the failure the Claude API raises when a replayed `thinking` block carries text that differs from what the API originally returned. It arrives as its own 400 error, worded "cannot be modified". Truncation, summarizing, re-wrapping and reformatting all qualify. The `prefix_diff.py` script, which compares a pair of requests, flags the case with this line:

```
! the thinking text of the block in messages[i] differs
```

Look for stores that trim or reformat thinking text, and change them to save and return each block byte for byte.